Since launch, a screenwriting-notes service has sent three headers with its raw HTTP calls to the Claude API. This week brings two changes at once: the company switches to a key scoped to the whole organization, and it turns on refusal fallbacks, the beta feature that re-runs a request declined on `claude-fable-5-2` on another model.

Each change adds a header. The beta feature requires `anthropic-beta`, and the organization-wide key requires `anthropic-workspace-id`. This Messages API request therefore needs all five:

```bash
curl https://api.anthropic.com/v1/messages \
  -H "Content-Type: application/json" \
  -H "x-api-key: $ANTHROPIC_API_KEY" \
  -H "anthropic-version: 2026-10-21" \
  -H "anthropic-beta: server-side-fallback-2026-07-01" \
  -H "anthropic-workspace-id: wrkspc_..." \
  -d '{
    "model": "claude-fable-5-2",
    "max_tokens": 16000,
    "fallbacks": [{"model": "claude-opus-4-8"}],
    "messages": [{"role": "user", "content": "Give notes on this heist scene."}]
  }'
```

The team should not copy this set onto Admin API requests, which refuse `anthropic-workspace-id`. The `fallbacks` parameter is rejected by the Batches API and is unavailable on Amazon Bedrock, Vertex AI and Microsoft Foundry.